On a busy street, in a crowded room, or next to other people's conversations, Claude may struggle to separate the user's voice from background noise. A more reliable approach there is to control the listening manually, by keeping a button pressed for as long as one is speaking and letting go at the end. Claude's beta voice mode calls this push-to-talk mode, and it is the alternative to hands-free mode, the continuously listening default.